Prompts in the Model Context Protocol (MCP) are prompt templates that a server exposes to clients in a standardized way. Through them, a server supplies structured messages and instructions for interacting with language models. A client can do three things with MCP prompts: discover which ones a server offers, retrieve the contents of a particular one, and provide arguments that customize it. MCP specification version 2026-07-28 defines the `prompts/list` request for discovery and the `prompts/get` request for retrieval.